A governance analyst at an appliance maker is building a list of every AI system the company touches. Her spreadsheet has one row for the whole company, and it cannot show which part the company plays for each system or how risky each one is rated.

The `ai-inventory` skill in AI Governance Legal, a plugin in the Claude marketplace, is an EU AI Act inventory kept per system. For each AI system it tracks two things. The first is the role: provider, deployer, importer, distributor, authorized representative or product manufacturer. The second is the risk tier, and the tiers include prohibited, high-risk and limited.

Because the record is per system, the analyst can have one entry marked deployer and another marked product manufacturer, each with its own tier, instead of a single label covering everything.